`"summarized"` is a value of `display`, the field in the Claude API `thinking` parameter that sets what each `thinking` content block returns. With it, the block's `thinking` field holds a summary of the thinking. Claude 4.6 and earlier models use this value by default. The `display` field works with `type: "adaptive"` (adaptive thinking) and with `type: "enabled"` (manual extended thinking). Both of these are valid `thinking` values for Claude Sonnet 4.6 (`claude-sonnet-4-6`):

```json
{"type": "adaptive", "display": "summarized"}
```

```json
{"type": "enabled", "budget_tokens": 10000, "display": "summarized"}
```